**Sharing `SKILL.md` with Claude A after a rule is skipped**

`SKILL.md` can state a rule that the agent still overlooks, as when Claude B, the instance using the Agent Skill, writes a regional sales report query and leaves test accounts in. The fix begins by giving Claude A, the refining instance, the current `SKILL.md` and a description of what happened. Claude A might recommend making rules more prominent, writing "MUST filter" in place of "always filter," or restructuring the workflow section. The developer reviews these, applies the refinements, and retests with Claude B on similar requests.